Farm-weather briefings have been written by the same Claude model for a long time, and newer generations have since shipped in its tier. Facing a tighter budget, the developer starts looking at smaller models.

An upgrade deserves a check before any step-down. When a workload runs a model a generation or two behind the current one in its tier, the cheapest lever can be the model string. In Anthropic's published runs, the cheapest upgrade was often the new model at a lower effort setting. The saving is not guaranteed: on a coding benchmark, Claude Fable 5.2 at default effort cost more per solved task than Claude Fable 5.1. It has to be measured on the briefings themselves.

The change is still a migration. The developer handles the breaking changes (the `migrate` subcommand of the `/claude-api` skill covers them), re-runs the prompt audit, and re-sweeps effort from the new model's default.